**Ctrl+C, Esc and `/loop` in an attached background session**

Ctrl+C at the idle prompt of an attached background session changed its behavior in Claude Code 2.1.295 (October 8, 2026). It began to leave a pending `/loop` wakeup, the loop's next scheduled run, alone. As a result, pressing Ctrl+C twice detaches from the session while the loop keeps running. The key that stops the loop is Esc.